The term "onboarding calls" has a narrow meaning for a company that offers Enterprise Frontier Safeguards (EFS) to its customers on Claude Platform. It covers two kinds of call that onboard a customer: user profile calls and eligibility list calls. Neither kind is tied to one particular workspace. A credential for any workspace is accepted, provided that the workspace belongs to the organization that carries the customers' traffic.